**Having Claude finish every subagent before continuing**

Claude Code offers a way to have Claude hold until its subagents complete without touching fork mode, the default-on setting that you would otherwise switch off. The trade-off is that background commands stop being available and the **Ctrl+B** shortcut no longer sends work to the background. If that is acceptable, give the environment variable `CLAUDE_CODE_DISABLE_BACKGROUND_TASKS` the value `1`.